For creating and retrieving Zoom Docs over MCP (Model Context Protocol), the recommended URL is `https://mcp.zoom.us/mcp/docs/streamable`, which uses Streamable HTTP. The fallback transport is SSE (Server-Sent Events), reached at `https://mcp.zoom.us/mcp/docs/sse`. Both addresses are listed in the Zoom plugin's `zoom-mcp` skill as the endpoints of the dedicated Zoom Docs MCP server.